When the user chooses Python, the `/new-sdk-app` command from the agent-sdk-dev plugin initializes the Claude Agent SDK project in one of two ways: it creates a `requirements.txt`, or it uses Poetry's initializer.

```bash
poetry init
```

Config files are optional for Python and are created only if needed. The starter file is `main.py`, which holds a basic query example along with proper imports and basic error handling.